**Getting the conversation back while Claude waits on a subagent**

Sometimes you ask Claude Code to wait for a subagent's report and then find you have other work to do in the meantime. You can resume working without sitting through the wait. In VS Code, click **Run in background**; in the terminal, the equivalent is pressing **Ctrl+B**. That keystroke sends nothing to the background if `CLAUDE_CODE_DISABLE_BACKGROUND_TASKS` is `1`.